**Q: Data model for the document-critique playground: what fields and state does it use?**

The document-critique template in the playground plugin (Anthropic's claude-plugins-official repository) gives each suggestion, a proposed change to the reviewed document, seven fields: `id`, `lineRef`, `targetText`, `suggestion`, `category`, `status` and `userComment`. The `status` value is pending, approved or rejected.

```javascript
const suggestions = [
  {
    id: 1,
    lineRef: "Line 3",
    targetText: "description: Creates interactive...",
    suggestion: "The description is too long. Consider shortening.",
    category: "clarity",  // clarity, completeness, performance, accessibility, ux
    status: "pending",    // pending, approved, rejected
    userComment: ""
  },
  // ... more suggestions
];

let state = {
  suggestions: [...],
  activeFilter: "all",
  activeSuggestionId: null
};
```

The `state` object holds three properties: `suggestions`, `activeFilter`, which starts as `"all"`, and `activeSuggestionId`, which starts as `null`.